**Two causes that need no follow-up**

Nadia, newly on call for a media company's developer tooling, opens tickets for every runner request whose cause isn't a brand-new session. Many of them need no ticket. Her company runs a Claude Code self-hosted environment (public beta on Team and Enterprise plans), where the orchestrator's `spawn-runner` hook reads the cause from `CLAUDE_RUNNER_SPAWN_REASON` (Claude Code v2.1.318 or later on the orchestrator).

Two values in her queue have nothing to check:

- `resumed`: the session was paused and now needs a runner again. For example, its runner released it under `--release-idle-session-min`, and later it received a new message.
- `prewarm`: a pre-warming request, with no session yet.

Nadia closes those tickets and removes both values from her ticket rule. The hook itself still starts a runner for them, as it should for any value.